**Q: I maintain a few jobs that take in records, reshape them and write them out somewhere else. I never know what to test there. Does Anthropic's Engineering plugin have any guidance?**

It does. The plugin's testing-strategy skill treats data pipelines as their own component type and recommends three things for them: input validation, transformation correctness and idempotency tests.

For jobs like yours, input validation concerns the records coming in, and transformation correctness concerns whether the reshaping step produces the right result. Idempotency means that repeating an operation has the same effect as running it once, so an idempotency test checks what happens when the job runs again on the same data. The skill lives in Anthropic's GitHub repository anthropics/knowledge-work-plugins, at `engineering/skills/testing-strategy/SKILL.md`.